**A cost ledger for one Claude Sonnet 5 agent, short job and long job**

Anthropic's triage agent on Claude Sonnet 5 gives a ledger of what each step saved. The input trimming and context lever runs date from August 19, 2026.

| Setting | 20-issue job | Long variant |
| --- | --- | --- |
| Caching off | $3.36 USD | not given |
| Prompt caching alone | $0.57 USD | $1.38 USD |
| Caching plus input trimming | $0.42 USD | $1.09 USD |
| Compaction added | 7% less | 32% less |
| Prune added | rewrote nothing | 39% less |

**Reading the top rows.** Input trimming here means image resizing and tool search. It took 26% off the cached 20-issue job and 21% off the cached long one. Going from $3.36 to $0.42 USD is an 88% saving, or 87.5% from the unrounded means.

**Reading the bottom rows.** These percentages are measured against the third row. Compaction was set to trigger at 50,000 input tokens on the short job, where it ran just once, close to the end of each run. On the long job the trigger was 80,000. Anthropic counts a change below 10% as no change, so the 7% entry is not a saving. The prune is a step that rewrites oversized search results. Both levers paid only when the run was long.

**How the trimming and lever rows were priced.** Each cost is a mean of three runs, calculated from the usage fields in the responses at Claude Sonnet 5's list prices: $2.50 USD per million tokens for cache writes and $0.20 USD for cache reads. The cache read price differs by model. Requests carried no thinking setting, and roughly 3 responses in 10 included thinking.